`BetaRBACGroupMember` is the type of each item that the Claude API's List RBAC Group Members endpoint returns. The items arrive in the response's `data` array when a caller requests `GET /v1/organizations/rbac_groups/{rbac_group_id}/members`. The endpoint is grouped with the beta organization endpoints in the Claude API reference. Like the rest of the RBAC Groups API, it is available to Claude Enterprise organizations only.